**`chats_count` and what each project kind contains**

`chats_count` on a Claude Compliance API project depends on what the project holds. A classic Claude project bundles chats. A project in the new projects experience is a single ongoing conversation where Claude coordinates related work and starts a thread for each task, and it holds remote sessions instead of chats. For that newer kind, marked by `is_coordinated` being `true`, the field counts sessions, up to 5,000. These project endpoints are available only to Claude Enterprise organizations.